Profile deletion on Claude Platform removes a customer's user profile and the eligibility mark set on it. That mark is used for Enterprise Frontier Safeguards (EFS) and covers zero data retention (ZDR) too. For a customer who keeps ZDR, the platform therefore follows a fixed order: move the customer to a new user profile that is approved, and delete the old one afterward. A replacement of this kind has to stay within the limit on changes.